A QA engineer named Tomás tests an internal question-answering tool by checking whether each reply matches a reference sentence word for word. Good replies keep failing because they are longer or phrased differently.

A model acting as judge fits this problem better, as the Claude Cookbook guide "Retrieval augmented generation" (July 2, 2024) shows. In its recorded end-to-end evaluation, Claude 3.5 Sonnet compared each Generated Answer from Claude 3 Haiku with a reference called the Correct Answer, and it graded on substance. Different wording did not cost an answer its pass, and neither did extra detail. Two conditions had to hold: the answer contained the Correct Answer's key information, and it did not contradict it. For example, a reply about Claude for Sheets that added installation and API key setup steps was marked correct because it kept the core point about copying the template.